Two colleagues at a ticketing company bring different complaints about Claude Code to their tech lead. Aisha can only get one task moving at a time. Daniel's single conversation keeps drifting, because code exploration and app checks crowd out the feature he asked for. The lead wonders whether one fix serves both.

They need different features. Aisha wants parallel sessions: additional full Claude Code instances, each working a separate task in its own Git worktree, started with a command such as `claude --worktree feature-auth`. These raise the number of tasks an engineer can have in flight. Daniel wants subagents: scoped helpers inside one session, with their own context window and tool limits, defined in Markdown files in `.claude/agents/`. These keep each session focused on its own task. In both cases the engineer steers and reviews all of it.